**Bash status line for Claude Code: I need the context percentage as a plain integer for arithmetic, and sometimes the value is null. One-liner?**

Read `context_window.used_percentage` from the JSON that Claude Code sends on stdin, default it with `jq`, and trim the decimals with `cut`:

```bash
input=$(cat)
PCT=$(echo "$input" | jq -r '.context_window.used_percentage // 0' | cut -d. -f1)
```

The `// 0` inside the `jq` filter is the fallback: when the field is null, you get `0`. Then `cut -d. -f1` keeps only what comes before the decimal point, leaving a whole number. Claude Code's progress bar example uses the result directly in shell arithmetic, as in `FILLED=$((PCT * BAR_WIDTH / 100))`.